**Decision guide: which interface follows a launch-your-agent build?**

What Anthropic's launch-your-agent skill builds on Claude Managed Agents is the worker agent. How the founder or the founder's users talk to that worker afterwards is a separate, deliberate decision. It is captured in interview question Q8, which asks who uses the agent and where, and it is written into NEXT-DIRECTIONS, the version plan. Three options exist.

**Choose terminal-only if you work alone.** For a solo founder, the scripts, `ant` and the Console are enough. The skill treats this setup as legitimate and complete.

**Choose an internal surface if you want something to look at.** The agent-overview page that the skill already generates doubles as a minimal spec and status view. When the need calls for more, the skill offers a generated interface as a tailored extension. That could be graphical output, a results viewer over the Files/Sessions API, or a way to interact with the agent. Claude Code builds it in a follow-up session.

**Choose productized if the agent sits inside your product.** Here the founder's own app owns the user experience. It creates sessions and vaults (credential stores) per user, streams events, renders outputs and surfaces tool confirmations. The skill leaves that app for the founder to build, and the build sheet, the record of every configuration decision, supplies the API map for doing so.

| Option | Who provides the interface |
|---|---|
| Terminal-only | Scripts, `ant`, Console |
| Internal surface | Overview page, optionally a generated interface |
| Productized | The founder's app |